While a summary is being generated in the background, a research notebook app runs a cleanup job that trims long tool outputs from old messages. The developer reasons that those messages are about to be discarded, so edits cannot matter.

They can matter. With on-demand compaction on the Claude API (beta `compact-2026-09-04`), the conversation keeps taking turns against the full history while the compaction request runs. After the signed `compaction` block is placed first, nothing before it is sent any longer. Even so, the kept turns, meaning those appended since the compaction request, are checked against the summarized messages in the state they had when that request was sent.

The app should suspend its cleanup for these messages. Leave them untouched between sending the compaction request and adopting the block, then drop exactly that range from the front of the history.